**Protecting minutes of tool work from a dropped connection**

A job on another system has been going for several minutes as an async tool call, and the next Claude Messages API request keeps hitting connection or overload errors. The sample Python loop would exit after the SDK's last retry and stop the job. To keep the job alive, catch those two kinds of error and resend the request, delayed and limited, as long as calls are running. This is a retry loop around the SDK, which is usually advised against but is accepted here since it preserves running work.